An outbound provisioning channel is what PingFederate uses for SCIM provisioning to Claude. The admin configures the channel to target the SCIM endpoint provided in the WorkOS setup flow, within Claude's Identity and access settings. SCIM is available only on Claude Enterprise plans and eligible Console organizations, so Team plans do not configure this channel.